Two of Anthropic's roles have different encryption-key permissions, and a junior developer at a solar-panel installer suspects a typo in one of them. Her team's Claude quoting assistant uses Enterprise Frontier Safeguards (EFS, in beta) with customer-owned storage, so the workspace's Sealed Safety Data sits in an Amazon S3 bucket in the installer's own AWS account.

The difference is intended, because the two IAM roles do opposite jobs. The role ending in `ingest` writes Sealed Safety Data under `slab/` and `media/`, and it holds `kms:GenerateDataKey` and `kms:Decrypt` on the bucket's KMS key. The role ending in `read` reads under `slab/`, `media/` and `slab-manifest/` and lists those three prefixes, with `kms:Decrypt` as its only key permission. She should leave both roles unedited, since Anthropic's checks fail if they find that a role has changed.